**New to MCP here. What does its "logging" feature actually do, and who decides how much gets logged?**

Logging in the Model Context Protocol (MCP) is a standardized way for a server to send structured log messages to a client. The client decides the verbosity, and it does so per request through the request's `_meta` field. The server then sends notifications that carry a severity level, an optional logger name, and arbitrary JSON-serializable data, so a message can hold a structured object and not only a line of text. Be aware that the feature is deprecated as of protocol version `2026-07-28`: new implementations SHOULD NOT adopt it, and the alternatives are `stderr` for stdio transports or OpenTelemetry for structured observability.